Belonging to AWS account `804820989669` is only the first test for a caller seeking transcript or review access to a customer's Amazon S3 bucket under Claude Platform's Enterprise Frontier Safeguards (EFS). The caller's role must have no path, sit in Anthropic's AWS organization as checked by `aws:PrincipalOrgID`, and declare a session job label (source identity) that the target role lists. Its external ID is `anthropic-efs:${OrganizationId}:${UserProfileId}`, or `anthropic-efs:${OrganizationId}` without a user profile ID. Its name must fit `anthropic-storage-broker-*` to assume `anthropic-efs-${RoleDigest}-transcripts`, or `anthropic-review-broker-*` to assume `anthropic-efs-${RoleDigest}-review`.